Tomás filled in his organization's outbound network list, then watched Claude run a Bash command on a developer's Mac that reached an unrelated site without trouble. His list held only **Package managers** and **Public web pages (web fetch)**. The field is **Allowed egress hosts**, on the Enterprise Admin Console's **Capabilities** page under **Organization settings > Desktop 3P**, and some of its entries don't count for Claude Code in the terminal. Those two entries, and any other entries that are objects, have no effect there. When the list holds nothing else, it doesn't turn the sandbox on, so Bash commands can reach every host. A list that has a `*` entry also has no effect in the terminal. To limit Bash commands on macOS, Linux, and WSL2, Tomás lists specific hosts and leaves out `*`.